**`HTTPS_PROXY` and the Claude Code installer**

The `HTTPS_PROXY` environment variable is the first fix for a Claude Code installer that hangs or fails behind a corporate network. In that situation the download host, `storage.googleapis.com`, is likely blocked. Set the proxy first, substituting your own proxy address and port, and then re-run the installer:

```bash
export HTTPS_PROXY=http://proxy.example.com:port
```

If setting a proxy is not possible, ask your IT team for the offline package.